**Decision guide: moving an integration to computer_toolset_20260801**

According to Anthropic's claude.com changelog, the computer use tool came out of beta and became generally available as a new toolset version, `computer_toolset_20260801`. A team deciding whether to adopt that version can work through three questions.

**1. Is the model supported?** When general availability was announced, Anthropic listed five models as supported with the new toolset on the Claude API:

- Claude Fable 5
- Claude Mythos 5
- Claude Opus 5
- Claude Sonnet 5
- Claude Opus 4.8

An integration built on a model outside this list was not covered by the announced support.

**2. Does an existing integration have to move right away?** The announcement did not remove the older releases. Anthropic said that earlier beta versions of the computer use tool remain available for existing integrations, so an integration written against one of them could continue to use it after the tool left beta.

**3. What does the upgrade involve?** Anthropic warned that upgrading changes two things: the request shape and the tool handling. A team should expect to revisit both how its requests are structured and how its code handles the tool, since swapping in the new version name is only part of the change.

Consider a team with a beta computer use integration that runs Claude Sonnet 5 on the Claude API. Its model is on the supported list, so it has two options: stay on its earlier beta version, or upgrade to `computer_toolset_20260801` and update its request shape and tool handling.